**I love that Claude Code's fullscreen mode doesn't flicker, but I select text natively all day and holding a key every time is driving me nuts. Must I go back to the classic renderer?**

No. Set `CLAUDE_CODE_DISABLE_MOUSE=1`, and fullscreen rendering (a research preview) stops capturing the mouse:

```bash
CLAUDE_CODE_NO_FLICKER=1 CLAUDE_CODE_DISABLE_MOUSE=1 claude
```

Your terminal then handles selection natively. Flicker-free drawing and flat memory use remain, and you can still scroll from the keyboard with `PgUp`, `PgDn`, `Ctrl+Home`, and `Ctrl+End` (though `Ctrl+End` doesn't reach Claude Code from a Mac keyboard).

Four mouse features go away inside Claude Code: clicking to position the cursor, clicking to expand, clicking URLs, and scrolling with the wheel.